**Context editing on the Claude API: an introduction**

A long conversation with Claude accumulates material: file contents, search results, earlier reasoning. Context editing is a Claude API feature that removes selected pieces of that history as it grows. Lower cost and staying inside the context limit are two of its benefits. The third is curation. Context is a finite resource with diminishing returns, and content that is no longer relevant degrades the model's focus, so deciding at runtime what Claude receives is a goal in itself.

The feature is in beta. A request turns it on by carrying the beta header `context-management-2025-06-27`.

On the server side, two strategies exist:

| Strategy | Identifier | What it removes |
| --- | --- | --- |
| Tool result clearing | `clear_tool_uses_20250919` | Old results returned by tools |
| Thinking block clearing | `clear_thinking_20251015` | `thinking` blocks from earlier assistant turns |

Both run inside the API and take effect before the prompt reaches Claude. Each has its own configuration, independent of the other.

Context editing is a specialist tool. For most long-running conversations, the primary strategy for managing context is a different feature, server-side compaction. A developer reaches for context editing in the specific scenarios where finer control is needed over exactly which content is cleared, such as an agent whose history is dominated by tool output that Claude has already processed.